Knowing that a Zoom recording has been processed and is available depends on the `recording.completed` webhook event. Removal is split in two, with `recording.trashed` for a move to trash and `recording.deleted` for permanent deletion, and `recording.recovered` signals a restore from trash. Cloud recording activity itself produces `recording.started`, `recording.paused`, `recording.resumed` and `recording.stopped`, the last described as paused/stopped. These eight recording events appear in the webhook subscriptions reference of the partner-built Zoom plugin in Anthropic's knowledge-work-plugins repository.